Dispatchers at a farm machinery dealer bring field mechanics into video sessions by ringing their phones, and they keep asking Ingrid, the developer, whether the call went through. Her app uses the Zoom Video SDK for Linux, which reports session events to the C++ interface `IZoomVideoSDKDelegate`. The API reference in the partner-built Zoom plugin (anthropics/knowledge-work-plugins) lists two phone callbacks and one callback in a group labelled CRC:

```cpp
// Phone
virtual void onInviteByPhoneStatus(PhoneStatus status, PhoneFailedReason reason) = 0;
virtual void onCalloutJoinSuccess(IZoomVideoSDKUser* pUser, const zchar_t* phoneNumber) = 0;

// CRC
virtual void onCallCRCDeviceStatusChanged(ZoomVideoSDKCRCCallStatus status) = 0;
```

`onInviteByPhoneStatus` passes a `PhoneStatus` together with a `PhoneFailedReason`, which Ingrid can show to the dispatcher. `onCalloutJoinSuccess` passes the user and the phone number, so she can match a participant to a number. The status of a call to a CRC device comes separately, as a single `ZoomVideoSDKCRCCallStatus` in `onCallCRCDeviceStatusChanged`.